When an `aws` command in a `ProxyCommand` fails under Claude Desktop on macOS or Linux with `Unable to locate credentials` or `You must specify a region`, give it a profile that supplies both things. Make sure `~/.aws/config` has a profile with a region and a way to get credentials that asks nothing of you, with `credential_process` as one option. Then point the `aws` command in the `ProxyCommand` at that profile by naming it with `--profile`.